Repeated connection attempts can push an account toward lockout when `ssh` can't launch Claude Desktop's SSH sign-in helper, because every attempt may send empty passwords to the host. The user should stop retrying the SSH remote session until the application control policy lets `ssh` start the helper, which displays OpenSSH prompts. Allow `claude-ssh-askpass` on macOS and Linux, or whichever program the `Not working:` line lists on Windows. The error card's details identify this case with the `What failed:` text `ssh seems unable to start it, though Claude can`.